**A rejected MCP helper credential hidden behind an OAuth failure**

Older Claude Code builds could point at the wrong cause when a Model Context Protocol (MCP) server turned down a credential. Even though the server's `headersHelper` command provided the `Authorization` header, Claude Code before v2.1.248 still went through OAuth discovery. If that step failed, the output could concern the auth server and not the rejected credential. The text it could fail with was `Incompatible auth server: does not support dynamic client registration`.